In Ravi's shared cluster, any pod can talk to any other pod. He is a network engineer, and he needs to decide who may connect to the new proxy that serves the company's Claude Code runners, some of which live on machines outside the cluster.

The Claude Code self-hosted Agent Proxy has two ports to guard. The listener, 8443 in the example Deployment, opens only to the runners or to the TLS terminator in front of the proxy. The health listener, 8081 in the example, opens only to monitoring, probes, and load balancer health checks. The pod gets no public address.

Ravi enforces these limits with a NetworkPolicy, and his network plugin must enforce it over both IPv4 and IPv6. Because some of his runners are outside the cluster, he also limits the internal load balancer's source rules to their network.